**Q: Can I try the bolna connector in Claude without signing up for Bolna? How does login work?**

You can't use it without signing up, because the bolna connector requires a Bolna account. Bolna is a voice AI platform for building and running phone-calling agents, and the connector lets Claude manage your Bolna agents and review call history and transcripts. For login, you sign in with your Bolna account via OAuth, the sign-in method that the connector's Claude marketplace listing names. Once you are signed in, Claude can use the connector's tools to list and inspect agents, view call batches, and check your account info and wallet balance.